**Healthy MCP tunnel stack, failing requests**

A Claude Enterprise MCP tunnel stack can look healthy while every request through it fails. One cause is a self-issued server certificate that the tunnel doesn't trust, a condition the proxy has no way of detecting. The stack's apparent health therefore doesn't show that the certificate is acceptable. To catch the problem ahead of time, put every certificate you issue through the server certificate check prior to deploying it.